**Customize > Skills: the three sections**

Customize > Skills is where each user in a Claude Team or Enterprise organization sees their skills, sorted into three sections:

- **Personal skills** holds what the user created or uploaded.
- **Shared with you** holds skills that colleagues shared directly with the user. They are grayed out until enabled.
- **Organization skills** holds skills that an owner provisioned and skills published to the organization. Users install these from the directory.